Invalid thinking blocks in a Claude batch item can be dropped by the API, and certain models can instead let them pass. A block counts as invalid when it fails the prefix check: something ahead of it in the conversation changed after Claude wrote it, or a thinking block between others was left out or moved. This drop-or-allow handling is what the Message Batches API applies, on models with preserved thinking, to any item that doesn't set `thinking.block_binding.prefix_mismatch_behavior`.